**We're on Enterprise. Who adds connectors, and what does `claude mcp add --web` do for a regular member like me?**

On Team and Enterprise plans the work is split: an Owner can add connectors (MCP servers on claude.ai) for the organization, and members connect them. When you run `claude mcp add --web` in Claude Code v2.1.332 or later with a claude.ai login, the address you give is checked against two places, your organization's connectors and the connector directory.

If your organization has already added a connector at that address, sign in on the page that opens, or connect it at claude.ai/customize/connectors. The command ends by itself once the connector is connected. Then run `/reload-plugins` or start a new session, and check `/mcp`.